**Q: Last month I worked out a pricing plan with regular Claude. Do I have to explain the whole thing again to Claude Duet?**

Probably not. Claude Duet, currently a research preview, can search your earlier conversations to pick up context, which saves you from repeating yourself. The search covers two sets of chats: the ones you've had in Claude Duet, and your chats in Claude that aren't inside a project. Your pricing conversation is searchable if it was an ordinary chat, but the search leaves it out if it took place within a project. Deleting a chat also takes it out of search, so a conversation you've removed won't turn up there.